**Closing the laptop on a remote task of six hours or less**

Suppose Claude Code is working on a remote dev box through Claude Desktop with your Claude account, the job needs no more than six hours, and you want to shut the laptop or quit Desktop. The task waits or stops if its sign-in expires, so Desktop needs a chance to renew it first. Send the final message, watch for Claude to begin responding, and leave the SSH session open for two more minutes before disconnecting.